**`/model` against project or managed settings in Claude Code**

The `/model` command changes the model of a running Claude Code session, and it can override a model that was set in project settings or managed settings. The override doesn't carry forward, because the project or managed value reapplies in new sessions. If a project's settings contain `"model": "opus"`, this command moves the current session to Sonnet, and the next new session goes back to Opus:

```text
/model sonnet
```